# Worked example: reading a `ghe_configuration_updated` activity

An admin edits a GitHub Enterprise (GHE) configuration, and the Compliance API endpoint `GET /v1/compliance/activities` returns the activity below. The values are illustrative, and `actor` and several other fields are trimmed.

```json
{
  "type": "ghe_configuration_updated",
  "ghe_configuration_id": "<configuration id>",
  "hostname": "github.example.com",
  "port": 8443,
  "previous_port": 9443,
  "is_active": true,
  "previous_is_active": false,
  "github_app_private_key_updated": true,
  "webhook_secret_updated": false
}
```

**What changed in plain view?** The port moved from 9443 to 8443, and the configuration went from inactive to active. A `GheConfigurationUpdated` object records a previous/new pair only for a setting that changed. Five pairs are possible:

| New value | Old value | Type |
|---|---|---|
| `display_name` | `previous_display_name` | string |
| `github_app_client_id` | `previous_github_app_client_id` | string |
| `github_app_id` | `previous_github_app_id` | number |
| `is_active` | `previous_is_active` | boolean |
| `port` | `previous_port` | number |

**Did the hostname change?** No. `hostname` is the GitHub Enterprise instance's hostname, it is immutable, and it appears here only for context. There is no previous value for it.

**What was replaced?** The GitHub App private key was replaced, and the webhook secret was not. The key itself is nowhere in the record, because this activity never records secret credentials, only whether they were replaced. Five optional flags, each a boolean or null, report replacements: `custom_ca_certificate_updated`, `github_app_client_secret_updated`, `github_app_private_key_updated`, `webhook_secret_updated` and `read_replica_hostnames_updated`.

The client ID and the client secret are treated differently: a changed GitHub App client ID shows both its old and new value, while a replaced client secret shows only a flag.